**Claude's Microsoft 365 integration and enterprise search**

Claude's Microsoft 365 integration and its enterprise search feature were announced together by Anthropic on October 16, 2025, in an article titled "Claude and your productivity platforms." The integration brings context from a user's documents, emails and calendar into conversations with Claude. Enterprise search lets Claude look across the tools that an organization has connected to it. Anthropic listed the article under the Claude Enterprise product.